**Which fields define an agent, and what do I keep from the response?** I'm writing the setup step for Claude Managed Agents in .NET and want to use Claude Opus 5.6 if the ID below is right.

`client.Beta.Agents.Create` in the beta C# SDK takes a `Name`, a `Model`, a `System` prompt and a `Tools` list. The model is given as a `BetaManagedAgentsModelConfigParams` object whose `ID` is the model string, such as `claude-opus-5-6`:

```csharp
using Anthropic.Models.Beta.Agents;

var agent = await client.Beta.Agents.Create(new()
{
    Name = "Test Writer",
    Model = new BetaManagedAgentsModelConfigParams { ID = "claude-opus-5-6" },
    System = "You write unit tests.",
    Tools = [toolset],
});
```

`toolset` is an agent toolset object built earlier. Keep `agent.ID` from the result; sessions are started with it, and the agent persists so it can be reused.